Project tags (beta) classify Claude Enterprise usage and cost by labels on claude.ai projects, and two nearby jobs fall outside them. Setting a spend limit on each member is work for the Spend Limits API. Changing Claude's settings in Slack is work for the Claude Tag API, and those Slack settings have no connection to project tags even though both names include "tag."